**Activity after the cap has been hit**

Output from one subagent may still arrive after a sibling has paused for lack of budget. In Claude Managed Agents (beta) multiagent sessions this is expected: all threads share one cap, but they pause independently, and a thread with a request in flight can finish it while another is already stopped. A client that wants to know which threads have paused tracks them one at a time, watching the session stream for `session.thread_status_idle` events that carry `stop_reason: budget_reached`.